**Textbook passage: the SMTP password in self-hosted Claude Managed Agents**

Mail configuration for a self-hosted Claude Managed Agents server is split in two. The settings file has a `mail` block with `host` (such as `smtp.example.com`), `from`, `recipients` and `username`. The password is kept apart, in the environment variable `CMA_MAIL__PASSWORD`. When the SMTP server accepts mail without a sign-in, both the `username` line and the password are omitted.

How the variable reaches the server depends on the deployment.

**Docker Compose.** The value is written in `.env`, wrapped in single quotes:

```text
CMA_MAIL__PASSWORD='your-password'
```

A single quote within the password is written as `\'`. Two password shapes are not allowed: one whose last character is a backslash, and one with a backslash directly ahead of a single quote.

**Kubernetes.** The value is stored in a Secret, `cma-server-keys`, or the one named by `server.secretName` if that is set. The password is first read at a prompt, with this command run by itself so that the shell history never records it:

```bash
IFS= read -rs SMTP_PASSWORD
```

It is then base64-encoded and merged into the Secret:

```bash
[ -n "$SMTP_PASSWORD" ] && printf '{"data":{"CMA_MAIL__PASSWORD":"%s"}}' "$(printf %s "$SMTP_PASSWORD" | base64 | tr -d '\n')" \
 | kubectl -n cma-server patch secret cma-server-keys --type merge --patch-file /dev/stdin
unset SMTP_PASSWORD
```

The command leaves the Secret's remaining keys in place, and `patched` in the output signals success. Deployments with `earlierNames: true` in the values file use the earlier object and command names. On both platforms, a server restart follows the password step.